**Q: What is the On-Call Kit's web-shop example ultimately trying to demonstrate?**

Its stated point is that nothing in the run required writing a playbook from scratch. The example, a fictional setup for a checkout on-call in Anthropic's oncall-kit repository, argues that the team's 41 past incidents already contained the playbooks. It describes the kit's job as "extraction, review, and gating". In the run, failure classes and reference files were drawn from incident history, a human merged and deleted proposed classes, and held-out incidents were replayed to pass a validation gate before any routines were installed.